**Default configurations in the `anthropic_beta_bedrock_agent` data source**

The Anthropic Terraform provider, which is in public beta, includes a data source named `anthropic_beta_bedrock_agent` that retrieves a Managed Agents agent on Amazon Bedrock. Its read-only `tools` attribute lists the tool configurations available to the agent, with every default filled in. Two of the nested schemas under `tools` that carry a block called `default_config` are covered here, and the two blocks have the same shape.

The first is `tools.agent_toolset_20260401.default_config`. It holds two read-only attributes: `enabled`, a Boolean, and `permission_policy`, the permission policy for tool execution.

The second belongs to `tools.mcp_toolset`, the schema for tools that come from an MCP server. That schema has three read-only attributes: `mcp_server_name` (String), `configs` (Attributes List) and `default_config` (Attributes). Here `tools.mcp_toolset.default_config` is the resolved default configuration for all tools from an MCP server. It too consists of the Boolean `enabled` and a `permission_policy`, both read-only.

In each block, `permission_policy` is a set of nested attributes rather than a string. It has three read-only members: `always_allow`, `always_ask` and `auto`. The same three names recur in the policies under `tools.custom` and `tools.mcp_toolset.configs`, so the policy structure is identical in all four places: `tools.agent_toolset_20260401.default_config`, `tools.custom`, `tools.mcp_toolset.configs` and `tools.mcp_toolset.default_config`.